**Q: Our plugin usage report has a big row called "third-party". Nobody here installed a plugin with that name. What is it?**

It isn't a plugin at all. In results from the Claude API's beta `GET /v1/organizations/analytics/plugins` endpoint, the `plugin_name` value `third-party` is an aggregate bucket. Whenever the client that reports plugin activity doesn't supply a plugin name, that activity lands in this row, whichever surface it came from.

Don't read the label as "plugins made by other companies". Your organization's own plugins can show up in two places: in their named rows when the client reported a name, and in `third-party` when it didn't. A named row for one of your internal plugins may therefore not hold all of that plugin's activity.